A newsroom's headline tester archives exactly what came back over the wire from each Claude call. After an upgrade, the archiving lines that read `raw.text` and `raw.content` no longer work, and a type hint fails as well.

The tester uses `.with_raw_response`, which exposes the HTTP response behind a call. In the `anthropic` Python SDK 1.x, that object offers methods where 0.x had attributes: `.text` becomes `.text()`, and `.content` becomes `.read()`.

```python
# raw is the result of a .with_raw_response call
# 0.x
body_text = raw.text
body_bytes = raw.content

# 1.x, synchronous client
body_text = raw.text()
body_bytes = raw.read()
```

The change applies to synchronous and asynchronous code alike, and the async client additionally needs `await` on these calls. Any annotation that names `LegacyAPIResponse` has to be replaced too.